A click aimed at invented coordinates and an action nobody expected are both known failure modes when a model such as Claude Sonnet 5 or Claude Opus 5.5 controls a desktop. The model can also err in deciding which tool to call. Such problems might be more frequent in uncommon software or in jobs that span multiple applications together, and careful prompting is the advice for complex requests. They are the vision accuracy and tool selection limitations of Claude's computer use tool.